**Moving one customer off the shared EFS bucket**

By default, every end customer in a platform's Google Cloud project shares that project's bucket and key for each region under Enterprise Frontier Safeguards (EFS), a beta feature of Claude Models on Google Cloud (Google managed). A single end customer can be the holder of both instead. Getting there starts with the platform's Anthropic account team, which supplies the complete procedure. The key and bucket are then attached to that customer's user profile, and the tool for attaching them is the data controls API, currently in beta.